**Dropping the remaining requests of an abandoned Java job**

Consider a job that starts ten asynchronous Claude API calls, then hits a failure that makes the remaining answers useless. Those calls could otherwise continue, retries included. With the Anthropic Java SDK running on Java 9 or a newer release, the job can end them through the objects it already holds. Each async call returned a `CompletableFuture`, and canceling one aborts its HTTP request and puts a stop to further retry attempts.